**Docker Compose, restored DB, self-hosted Claude Managed Agents. Command to bring up the server alone? Does it change for older releases?**

Name the server's service so that nothing else in the stack's sandbox side starts yet:

```bash
docker compose up --build -d cma-server
```

A stack that uses `docker-compose.scale.yml` also needs its load balancer, which you start by adding `lb` at the end:

```bash
docker compose up --build -d cma-server lb
```

The release does matter. If the old release that you're returning to is earlier than 0.16.0, it has earlier service and command names, and you must use those from this step through the rest of the restore. That condition holds on Kubernetes as well as on Docker Compose.